**My script sends one delete for a draining bucket, then removes the IAM roles. Is that safe?**

No. On Claude Platform, deleting a draining Enterprise Frontier Safeguards (EFS, beta) storage destination through the Admin API takes more than one call. In the Python SDK, the call deletes the External Storage, Anthropic's record of your Amazon S3 bucket:

```python
client = anthropic.Anthropic()

deleted = client.beta.organization.external_storage.delete(
    "estrg_01SDCCSbTxrXDpWc1phhtcfK"
)
```

The first call returns a 400 error with `external_storage_in_use`. Get the External Storage and read `status.removal_started`. If it's `false`, the error message says what to do. If it's `true`, the removal is irreversible, so resend the delete every few minutes until it succeeds, which can take about 30 minutes. Contact your account team if it's still refused after an hour. Remove Anthropic's access only after success.